`skills/list`, the method that enumerates a server's skills in the MCP Skills Extension (SEP-2640, Final, created 2026-04-23), gives no guarantee that skill names are unique. Names in one listing SHOULD be unique, yet hosts MUST NOT assume they are. Two skills at different paths can end in the same segment: `acme/billing/refunds` and `acme/support/refunds` both carry the name `refunds`. A skill nested inside another can also have the same name as a top-level skill.